Conversation history in the Anthropic Go SDK is a `[]anthropic.MessageParam`, but a Claude API response arrives as a `Message`, which is a different type. In a manual tool use loop, the assistant's turn belongs in that history before the tool calls are processed, so a conversion is needed. The method that performs it is `resp.ToParam()`.

```go
resp, err := client.Messages.New(context.Background(), anthropic.MessageNewParams{
    Model:     "claude-opus-5-6",
    MaxTokens: 16000,
    Messages:  messages,
    Tools:     tools,
})
if err != nil {
    log.Fatal(err)
}
messages = append(messages, resp.ToParam())
```